Ines runs finance for a small logistics startup, and she wants to know which stretch of time the company pays runtime for when its agent works on Claude Managed Agents. Her engineer had been subtracting the creation timestamp from the current time, which also counts the time the agent sat waiting.

The session object has a field for this. Create Session (`POST /v1/sessions`, a beta endpoint used with `anthropic-beta: managed-agents-2026-04-01`) returns a `usage` object, and `usage.active_seconds` is the cumulative time, in seconds, during which at least one of the session's threads was in running status. The session's runtime cost is priced on that duration. The field is an optional number in double format, so Ines's report should handle a missing value. In a sample create response it reads:

```json
{
  "usage": {
    "active_seconds": 0
  }
}
```